Anthropic's text watermark has no effect on what Claude's output says, how good it is, or how easily it reads. The watermark is the mark carried by text from supported Claude models, and meaning, quality, and readability all stay the same when it is present. A developer building on the Claude API does not trade any of those three properties for the mark. Coverage by model and platform appears in the support article "How Claude marks AI-generated content."